**Looking for a `detach()` method on Claude Tag Bundles in the Python SDK. What's it called?**

You detach by deleting the attachment, which the Claude Tag API (beta, Claude Enterprise organizations only) calls a Bundle target. Pass the target's `btgt_` ID first and the Bundle's `capp_` ID as `bundle_id`:

```python
client = anthropic.Anthropic()

deleted_target = client.beta.organization.claude_tag.bundles.targets.delete(
    "btgt_011CZkZpBv9yQd6wKhAr8MnU1CZkZwPd5fSj8tMxUr3ZcH",
    bundle_id="capp_011CZkZjLP1cWxj5EtMmdgbq",
)

print(deleted_target.bundle_target_id)
```

The returned object's `bundle_target_id` names the attachment that was removed. The same call works whether the target is a Slack channel or a Slack workspace, and your Enterprise Admin API key needs `write:claude_tag`. Only that one attachment goes away. Claude keeps the Bundle's access through any other attachment, such as one on the channel's workspace.